Sofia, a data engineer at a streaming service, has uploaded `streaming.csv` with the Files API of the Anthropic API and turned on the code execution tool, which lets Claude run Python in an isolated Docker container. She still has to make the file available to the code that Claude runs.

A container upload block does that. It sits in the user message's content alongside a text block with her request. In this Python example, `upload` and `add_user_message` are helper functions, and `file_metadata.id` is the file ID returned by the upload:

```python
file_metadata = upload('streaming.csv')

messages = []
add_user_message(
    messages,
    [
        {"type": "text", "text": "Run a detailed analysis to determine major drivers of churn."},
        {"type": "container_upload", "file_id": file_metadata.id},
    ],
)
```

The block's `type` is `container_upload`, and its `file_id` field holds the ID.